Missing Transcripts in a workspace on the beta Enterprise Frontier Safeguards (EFS) can trace back to one toggle being off when the requests went out, and switching it on later might not fill the gap. Before any request reaches an EFS workspace on Claude Models on Google Cloud (Anthropic managed), open platform.claude.com/data-controls/compliance, the Compliance page of the Claude Console. Confirm there that the toggle is on and leave it that way. It is labeled **Compliance API**.